An event-planning startup wants its agent to gather a booking in stages: venue details on one screen, headcount and dates on the next, then catering. Jonas, the developer, tried to squeeze this into Claude's built-in multiple-choice questions and found that the format didn't fit.

Custom tools in the Claude Agent SDK are the choice for collecting structured input such as forms, wizards or multi-step workflows. The built-in `AskUserQuestion` tool uses a multiple-choice format, with 1-4 questions per call and 2-4 options each, and Claude generates those questions and options itself. A booking wizard with its own fields and sequence goes beyond that.

Jonas builds the wizard as a custom tool. He keeps `AskUserQuestion` for short clarifications that Claude raises, such as choosing between two seating layouts.